A 404 after trying to delete a Plugin's installation setting in a Claude Enterprise organization can mean that there was nothing to delete for that target, or that the Plugin is owned by a member instead of the organization. The first case includes asking to remove the `organization` setting from a Plugin that is already following its marketplace's default, because no organization-wide setting exists then. Both responses come from the Plugins API endpoint Remove Plugin Installation Setting, `DELETE /v1/organizations/plugins/{plugin_id}/installation_settings/{target}`.